Fine-grained tool streaming, the Claude API feature that streams tool inputs without server-side JSON buffering, is eligible for zero data retention. That eligibility carries a condition: restrictions apply to Covered Models. The status reads "Eligible (restrictions apply to Covered Models)", and it concerns requests made to the `/v1/messages` endpoint, where the feature is enabled per tool with `eager_input_streaming`.